The recommended export prompt for a memory import in Claude's legacy memory experience (still used by a small number of Team and Enterprise organizations) is written to collect all of your context in one chat with your current AI service. It asks that service to list every stored memory and any learned context in a single code block, with each entry formatted as "[date saved, if available] - memory content". It also asks the service to preserve your words verbatim where possible, to avoid summarizing, grouping or omitting entries, and to confirm afterward whether the set is complete. The import itself is experimental.